Seeing headers and bodies in Anthropic TypeScript SDK logs is not guaranteed once you change where the logs go, since that visibility varies from one logger to another. The default, `globalThis.console`, prints them, while pino limits its output to message text. Keep the difference in mind when choosing a library for the `logger` client option. Most are supported, and the list includes winston, bunyan, consola, signale, @std/log and pino.